Rosa maintains a shared collection of Claude plugins at a logistics firm. A colleague building an Android app asked her whether the Zoom Phone guidance in one of those plugins would cover his platform, and she wanted to know where that guidance came from before answering.

The plugin is the partner-built Zoom plugin in the GitHub repository anthropics/knowledge-work-plugins, and its Zoom Phone skill records its origin in `skills/phone/references/source-map.md`. The skill was built by crawling Zoom's developer documentation at `https://developers.zoom.us/docs/phone/`. That crawl ran with depth `10` and concurrency `10`, and Android was excluded from it.

Rosa could therefore tell her colleague that the Zoom Phone skill rests on Zoom's own phone documentation, gathered from that address, and that Android had been left out of the crawl that produced it.